Priya runs marketing alone at a twelve-person furniture company. In one week she has to write a product announcement, sketch the spring promotion, check what a rival is saying and report last month's results to the owner. She wants a single add-on for Claude that spans all of that work.

Anthropic publishes a Marketing plugin in its GitHub repository anthropics/knowledge-work-plugins. A plugin there bundles skills, connectors, slash commands and sub-agents for a specific job function. The Marketing plugin covers five areas: content creation, campaign planning, brand voice management, competitive analysis and performance reporting, which match the items on Priya's list.

The plugin is primarily designed for Cowork, Anthropic's agentic desktop application, so that is the setting it was built around. It also works in Claude Code, so a colleague of Priya's who already uses Claude Code can use the same plugin there.